**Q: To move my `ant` login to another workspace, is editing the profile's config enough, or is there a second step?**

There is a second step. In `ant`, the CLI for the Claude API, `ant profile set` edits config keys such as `workspace_id`, `base_url` and `organization_id` on a saved profile. It does not rebind credentials that were already issued, so you must log in again under that profile to mint a token for the new target:

```sh
ant profile set workspace_id wrkspc_01... --profile analytics
ant auth login --profile analytics
```

The profile must already exist, because `ant profile set` never creates one. For a brand-new profile, start with `ant auth login --profile <name>`, which creates it.